**Q: I've taught ELA for years and want specifics. Which kinds of above-level extension does `k12-lesson-differentiation` accept?**

Rule R7 in the ELA reference of Anthropic's skill requires at least one of six types:

1. **Author's craft analysis:** why the author made a choice and what effect it creates.
2. **Perspective shift:** retelling from another point of view, arguing the opposing claim, or rewriting from a different rhetorical purpose.
3. **Cross-text synthesis:** comparing argument, structure, author perspective or theme with a second text.
4. **Structural insight:** a generalization about genre, structure or author strategy that the at-level task treats as a single instance.
5. **Open generative task:** producing something new, such as a counterargument.
6. **Forward-standard preview:** a real conceptual element from a higher-grade ELA standard, not just its vocabulary.